A Mac needs macOS 13 Ventura or later to meet the requirement that Claude Desktop set on 2026-09-08, so Macs on older macOS versions fall below the minimum. That requirement was announced together with a move of the app's runtime to Electron 44 (Chromium 152). The release that made both changes was Claude Desktop v1.49585.0.